**A switched-off plugin blocks the pull request command**

Hana, a graduate student maintaining her lab's analysis code, tries to open a pull request from Claude Code and sees `/ship comes from the built-in plugin Ship`.

Both `/ship`, which opens a pull request, and `/steward`, which has Claude keep working on one that's already open, come from Claude Code's built-in Ship plugin. The same fix applies to `Nothing started. Claude Code's built-in /ship comes from the Ship plugin` and to the `/steward` versions:

1. If the message names a setting, such as `disableBundledSkills`, remove that setting first.
2. In a terminal session on Claude Code v2.1.359 or later, run `/plugin` at the Claude Code prompt, open the **Built-in** tab, and turn on **Ship**.

When an organization has turned the plugin off, the person to ask is the administrator.